During an evening on call, Ingrid wants a quick look at which tunnels exist. She has only a terminal and an API key stored in an environment variable, and she doesn't want to set up a project for one lookup.

A single curl command against the Claude API's List Tunnels endpoint does the job:

```bash
curl https://api.anthropic.com/v1/tunnels \
    -H 'anthropic-version: 2026-10-21' \
    -H 'anthropic-beta: mcp-tunnels-2026-06-22' \
    -H "Authorization: Bearer $ANTHROPIC_API_KEY"
```

The key from `ANTHROPIC_API_KEY` is passed as a Bearer token in the `Authorization` header, and the double quotes on that line let the shell insert its value. The `anthropic-beta` line is required by the Tunnels API, which is in research preview and may change without a deprecation period. With no query parameters, Ingrid gets up to 20 non-archived tunnels, newest first.